Portfolio-rebalance-review, a skill in Anthropic's Claude for Financial Advisors plugin, advises against rebalancing for rebalancing's sake. It gives two reasons: drift (the allocation's movement away from its targets) is fine while it stays within bands, and tax costs can exceed the benefit of rebalancing. When the call is close, the skill tells Claude to show the breakeven.